Data exfiltration is one of four agentic risks in Anthropic's "The enterprise guide to securing coding agents," dated November 23, 2026. Organizations handle it today with egress allowlisting at the network layer. The guide says an agent changes the picture in two ways. A compromised agent can send data out through services that are already allowed, and unlike traditional malware, it can try multiple routes that the attacker doesn't have to define in advance.